Results from an eval round say more when there is a stated expectation to hold them against. For that reason the optimizer in a search for a cheaper Claude setup commits in advance to a point estimate plus an 80% interval for both the score and the cost of each tested configuration, and lists the outcomes that would declare the lever dead. Those listed outcomes are named falsifiers. A miss leads to shifted, wider intervals next round. The practice is to make the optimizer predict before it measures.